# Troubleshooting: spend-alert banner and refused requests in Claude for government

**Symptom.** A spend-alert banner shows on every page of the organization admin portal, and the organization's Owners and Primary Owners have received an email. Some people may report that their requests are refused.

**Cause.** The billing account, the funding pool behind usage on self-managed seat tiers, is low or empty. Claude for government raises the banner and sends the email as the balance runs low, and does so again when the balance runs out and requests are refused. An organization with only Anthropic-managed seat tiers receives neither.

**Related sign.** Where the **Billing** page shows the balance, the color of the bar beneath it follows the spend alerts. Do not judge the remaining funds by the bar's length, which reflects only what was used and leaves out expired credits.

**Getting one person working now.** People on Anthropic-managed seat tiers keep working when the balance is exhausted. Move the affected person to an Anthropic-managed tier and they can work again.

**Restoring funding.** Contact your tenant administrators. They arrange funding with Anthropic, so requests for credits go to them.

**Clearing the banner.** There are two ways:

1. Anthropic adds more credits to the billing account. The banner stays in place until then.
2. You move everyone to Anthropic-managed seat tiers and delete your self-managed tiers. Both parts are needed, because the exemption from alerts applies to an organization that has only Anthropic-managed tiers.